An outline of the ideal customer interaction is the first planning document for a customer support chatbot built with Claude. It records how a customer is expected to interact with Claude and at which points that happens, usually as alternating customer and Claude turns. Anthropic's customer support agent guide asks for it before any building starts, because the outline helps determine the solution's technical requirements. In the guide's car insurance outline, for instance, one step has Claude calling a quote generation API tool.